An IT lead at an events company once ran a script under a salesperson's HubSpot account. When he later read HubSpot's audit log, he could not tell which entries came from the script and which came from the salesperson. Now the team wants Claude to read deal data, and he does not want the same muddle.

The HubSpot connector for Claude Tag is built on a private app, and that private app acts as its own identity in HubSpot's audit log. Claude connects with this credential of its own rather than a person's.

To set it up, he creates a private app in HubSpot and selects the needed read scopes, typically `crm.objects.contacts.read`, `crm.objects.companies.read`, and `crm.objects.deals.read`. He then enters the app's token in the **Claude's private app token** field when adding HubSpot under **Organization settings > Claude Tag > Claude's connectors**.